**Many members, one connector, one entry**

When several members of a Claude Enterprise organization ask for the same connector in claude.ai's connector directory, their asks are not listed one by one in the Claude API. They are combined into a single record per directory connector, counted as long as a current member has asked for it. To refer to that record, code uses `directory_connector.id`, since no separate identifier exists. The beta Connectors API calls this combined record a Connector Request.